The IT lead at a fabrication plant is asked whether any systems must be hooked up before estimators can have Claude read customer price requests. For the customer-inquiry-intake skill in the Claude for Manufacturing plugin, the answer is no. The skill requires no connector and runs on a pasted email or an uploaded PDF.

Connections add more to read. The skill can read Microsoft 365 mail, attachments and document libraries. It can also read the plant's ERP, its business records system, when that is Oracle NetSuite or Infor M3, for the actual cost on closed work orders and for quote history.

One limit depends on which ERP the plant runs. Prior quotes for similar parts come from Microsoft 365 documents and NetSuite quote history. Infor M3 gives no prior quotes, so at an Infor M3 plant documents are the only source for them.